An AWS account link, which lets Anthropic tie user profile IDs on Amazon Bedrock requests to a platform's user profiles, is normally started under **Linked accounts** in Anthropic's Verification Portal. That starting point is wrong in two cases. If the platform wants zero data retention (ZDR) for the account, or wants Enterprise Frontier Safeguards for it, the link must always be started from AWS. The platform's Anthropic account team explains how to do that.